**Does shutdown order matter before the restore swap on Kubernetes?**

*My plan for our self-hosted Claude Managed Agents restore is to scale the servers down, rename the databases, and leave the sandboxes alone since they aren't the database.*

Change that plan. Everything has to be stopped before the rename, in this order:

1. The dispatcher, which manages sandboxes, and the sandbox pods, in each environment's namespace.
2. The servers.
3. Only then, the database swap.

The risk is file loss. Sessions created after the backup lose their `/workspace` files in a restore unless you copy them, and if you swap while components are still running, those files can disappear before you've had the chance to make the copy.